An older API account gets no exemption when it calls Claude Mythos 5.2 or Claude Fable 5.2. On both models, the Messages API verifies for all accounts, old and new, that each encrypted reasoning record, called a thinking block, is resent with the context that generated it. An account created before August 31, 2026 can therefore be unaffected on Claude Opus 5.5 and still be checked after moving to Claude Fable 5.2. This verification is preserved thinking.